Before swapping an advisor model or deleting the advisor tool midway through a Claude Messages API conversation, check whether `messages` contain thinking blocks, because both changes can then fail the prefix check. Deleting the tool from `tools` also has conditions of its own. These two changes are the available remedies when a request uses async tools and its advisor model doesn't support them; a replacement must be an advisor model that does. The 400 error for this case is `cannot be used as an advisor in a request that uses async tools`.